# Questions from a new Claude plugin owner

A Claude plugin is a package of skills (instructions for specific tasks) and connectors (access to tools such as Google Drive or Slack), distributed to specific teams or a whole organization.

**Can I keep my plugin under version control?**
Yes, through GitHub sync. The organization connects a private GitHub repo as a plugin marketplace. Edits merge through the usual pull request process and then sync to users automatically.

**When should people get the plugin?**
Early. Users who install a plugin and run its skills soon pick up Claude faster. Admins should have relevant plugins available as the pilot phase ends, and launch communications should explain how to use them.

**What about people hired after launch?**
Put the plugin into onboarding. Anthropic's suggested Day-1 checklist has a new hire authenticate 3 connectors, install the department plugin and run its flagship skill. The list begins with installing the Claude desktop app, which applies if the person's work needs files and applications on their computer or if the organization requires the app.

**Teammates are building their own skills. Should I stop them?**
For most teams, no. The best balance is usually the guided-creation posture, under which people create freely and a review stands between a skill and org-level promotion.

**How do I avoid five versions of the same skill?**
Three practices work together against duplicates and low quality: namespace skills by department, hold a curation review every quarter, and use the champion model, in which trusted power users build for their teams and maintain their department's plugins.